A freelance consultant has a client meeting tomorrow and no slides. His habit is to record a rambling voice memo, transcribe it, and build the deck by hand that evening. With Claude's voice mode, he can hand over the job by speaking and continue thinking aloud while it gets done.

He starts voice mode in a chat and says what he needs, for example, "I'm meeting a customer tomorrow. Find my notes from our last few calls and make me some slides." He keeps talking while Claude works, and Claude tells him about the results during the conversation.

Giving Claude tasks in voice mode, like making a presentation, is available on Pro, Max, Ultra, and Team plans. It isn't available on Free or Enterprise plans, or in Claude for Apple Watch, so he should check his plan first.